Moving a developer into another IdP group does not change their permissions in a running Claude Code session right away when they connect through a Claude apps gateway. Two waits stack up. First, the gateway has to see the new group, which happens at the next silent refresh. Second, the open session has to fetch the newly matched policy's permission rules, which takes up to an hour more through the managed-settings poll. The first wait is limited by the `session.ttl_hours` setting.